**MYOB in tax-season-organizer**

MYOB is used by the tax-season-organizer skill in Anthropic's Small Business plugin for quarterly mode only, read-only and on the profit and loss side. It gives net profit with a monthly or quarterly breakdown and a prior-year comparison, the input a quarterly estimate needs. The skill lists three limits. MYOB has no contractor or payee detail, so it has no role in 1099 preparation and the payee list falls back to PayPal, Stripe or a CSV. It provides no bank balances. It covers three financial years only: the current one and the prior two.